Callum tidied his team's saved audit script by moving its name into a constant at the top of the file. Since then, typing `/` in Claude Code no longer suggests the command.

The cause is a rule for the `meta` block of a saved dynamic workflow, the script that orchestrates subagents. `export const meta` has to be the first statement in the file. It must be a plain object literal containing a `name` and a `description`. When it holds anything beyond literal values, for instance a variable, a function call or a spread, Claude Code removes `/<name>` from `/` autocomplete.

Callum broke both requirements: the constant came first, and `meta` referred to a variable. He restores the literal form at the very top:

```javascript
export const meta = {
  name: 'audit-routes',
  description: 'Audit every route handler for missing auth checks',
}
```

Running `/reload-skills` then makes the current session re-read the workflow directories.